**Q: Pulling the Claude Compliance API feed with keys restricted to two different orgs, I see what looks like the same sign-in under two different `id` values. Bug?**

That is expected behavior in `GET /v1/compliance/activities`. Certain activities apply to several organizations at once: some sign-ins, failed sign-ins and sign-outs, plus some changes to the parent organization's security settings. For these, the feed records a separate copy for every organization the activity applies to.

Each copy carries its own `id`, which explains the two values you found. To tell which organization a copy belongs to, read its `organization_id` and `organization_uuid` fields. On a copy, both fields identify the organization it was copied to. Only some activities of these kinds are copied, not all of them.